A real-estate startup plans to let Claude sort floor-plan files by running shell commands, and the cheapest plan is to run them straight on the web server behind a function that screens each command. The developer wonders whether that screen is enough.

It isn't. With the Claude API's bash tool (`bash_20250124`), Claude doesn't run anything itself. It names a command in a `tool_use` block, and the application runs that command in a shell it owns. A validation check in front of the shell works as a tripwire for obvious mistakes and does not enforce a boundary. A check that looks for shell operators as separate words, for instance, misses `cat data.txt|grep x`.

The control that counts is isolation. The startup should run the entire bash session inside a container or a virtual machine, and treat the screening function as an extra layer for catching plain errors.